**I'm tidying up our Claude Platform organization. Can I rename the default workspace, or delete it? I also can't find where to add people to it.**

Neither change is possible. Every Claude Platform organization comes with a default workspace, and it cannot be renamed, archived, or deleted.

You can't find a place to add people because the default workspace has no member list of its own. Whether someone can access it follows from that person's organization role, meaning the role they hold in the organization as a whole. If you want a workspace with a membership that you choose yourself, create an additional workspace. Additional workspaces are the ones to which you assign members, service accounts, Developer API keys, and resource limits.